Finishing all async tool calls doesn't make compaction on demand usable again in a Claude Messages API conversation. What matters is whether a running result or a late result is still present in `messages`, not whether any call is active. While one is there, omit the `compaction` parameter. Setting it anyway produces a 400 `invalid_request_error` that says `` `compaction` cannot be used with a running or late `tool_result` ``.